An administrator who wants to see which webhook endpoints are owned at the organization level, as opposed to those owned by an individual workspace, needs a Claude API listing that covers only the first kind. That listing is List Organization Webhook Endpoints, reached at `GET /v1/organizations/webhooks`. A workspace's own webhook endpoints never show up in it. The feature is in beta: requests carry `anthropic-beta: webhooks-2026-10-07`, Anthropic must have turned the feature on for the organization, and HIPAA readiness must not be enabled.